**Troubleshooting: the train score rises but the held-out score stays flat**

*Symptom.* You are hillclimbing an eval for a Claude application, which means running repeated rounds in which an analyzer reads results on a train set and proposes fixes. The train set shows a healthy gain, and the held-out test set does not move.

*Likely cause.* This pattern is the signature of a split selected by low baseline score. Someone built the train slice by hand from the worst-scoring cases, and that choice guarantees two problems.

The first problem is a distorted view. Every case the analyzer reads is pathological, so the fixes it proposes target the tail of the distribution and miss the population that the test set represents.

The second problem is regression to the mean. Cases chosen because they scored low will tend to score higher on a re-run through chance alone, so they appear to improve whether or not any change helped.

*Diagnosis.* Find out how the split was made, then compare the train mean and the test mean from the baseline run. The two should agree within noise. A larger gap shows that the split needs replacing.

*Fix.* Draw the split at random, stratified by `tags[0]`, the first tag on each case. Baseline score must never take part in the selection, because train and test have to be the same population. Check the baseline means again, and re-draw if they disagree. The proper time for this is before round 1 of the hillclimb.

A random split does not take failures away from the analyzer. It can still concentrate on the failing cases that fall within the train set.